A site reliability engineer named Tomás has set up Claude Code's self-hosted Agent Proxy on a virtual machine before. Now he is moving it to a Kubernetes pod and wonders whether the key needs a different procedure. He has also thought about pasting the key into a chat message so that a teammate can load it for him.

The key is issued the same way for a pod as in the VM setup steps, so that part is familiar. Handling it has a firm rule, though: type or paste the Agent Proxy key only in your own terminal, and only into a prompt that reads it without echo, meaning the characters don't appear on screen. A shell prompt such as `read -rs KEY` reads input that way. Passing the key to a teammate through chat breaks that rule, so Tomás enters it himself.